**Reading a response field the editor doesn't know**

While building a sports-recap generator, a developer notices a property in the Claude API's response that her editor won't autocomplete. TypeScript refuses to let her read it. She assumes the Anthropic TypeScript SDK removes unknown fields and starts writing her own parser for the raw response.

The property is already on the parsed object. The SDK neither validates the API's response nor strips extra properties from it, so only the type definitions lack the field. She has two ways past the compiler: a `// @ts-expect-error` comment above the access, or a cast to a type that includes the property. In this example `baz` is a placeholder.

```typescript
const message = await client.messages.create({
  max_tokens: 1024,
  messages: [{ role: "user", content: "Hello, Claude" }],
  model: "claude-opus-5-6"
});

// @ts-expect-error baz is undocumented
console.log(message.baz);

const extended = message as Anthropic.Message & { baz?: string };
console.log(extended.baz);
```